**What the export prompt asks for**

Before moving to Claude, marketing manager Amara wants to know exactly what her old AI assistant will be told to hand over. The prompt that Anthropic recommends for a memory import into Claude covers six areas:

- Instructions about how to respond: tone, format, style, "always do X", "never do Y"
- Personal details: name, location, job, family, interests
- Projects, goals and recurring topics
- Tools, languages and frameworks
- Preferences and corrections made to the assistant's behavior
- Any other stored context

The wording is not fixed. Amara can customize the prompt to exclude any sensitive information before importing into Claude. Because Claude's memory focuses on work-related topics, Claude may not retain imported personal details unrelated to work. Memory imports are experimental and are available on all plans, on the web and in Claude Desktop.